**Invalid characters in Claude Code custom request headers**

A curly quote or a zero-width space is a character that an HTTP header can't carry. If one appears in the name or value of a custom header, Claude Code v2.1.227 or later fails the request, and the error points to the offending pair by its position. Those pairs use the `Name: Value` format, one per line when there are several, and they come from the environment variable `ANTHROPIC_CUSTOM_HEADERS`. This settings file example uses placeholder names:

```json
{
  "env": {
    "ANTHROPIC_CUSTOM_HEADERS": "X-First: a\nX-Second: b"
  }
}
```